While filling in the Claude Console form for a payroll-question chatbot on Azure Kubernetes Service (AKS), a developer searched the shell history for "audience" and pasted `api://AzureADTokenExchange`. That value belongs to a different hop.

Workload Identity Federation (WIF) through Entra Workload Identity involves two tokens, each with its own audience:

- `api://AzureADTokenExchange` is Microsoft Entra's fixed audience for incoming Kubernetes service account tokens. Its place is the `--audience` flag of `az identity federated-credential create`.
- The client ID of the app registration that represents the Claude API (`<APP_ID>`) is the `aud` claim of the v2.0 token that Entra issues. Anthropic compares this claim with the `audience` of the federation rule, the record that decides which tokens may be exchanged.

The rule for the chatbot should therefore contain `"audience": "<APP_ID>"`. Decoding an Entra token fetched inside a labeled pod shows the exact `aud` to copy.